# Prompts in the Model Context Protocol

The Model Context Protocol (MCP) lets a server define prompts. A prompt is a set of user and assistant messages that an MCP client can retrieve and use. Prompts should be high quality, well-tested, and relevant to the overall purpose of the MCP server that defines them.

A prompt sits between two things: functionality that was defined in advance, and the needs that a user brings at the moment of use. The predefined messages give Claude a structured starting point for a complex task. Parameters keep the prompt flexible, since the values that differ from one request to the next are filled in when the prompt is requested.

## From selection to finished task

Using a prompt in an MCP client follows four steps:

1. The user selects a prompt, such as one named "format".
2. The system asks for the required arguments, such as which document to format.
3. The prompt is sent to Claude with the interpolated values, meaning the argument values inserted into the prompt template.
4. Claude can then use tools to fetch additional data and complete the task.

Step 3 is simple because of what the client receives. When a Python MCP client calls the session's `get_prompt` method, the result has a `messages` field, read as `result.messages`. Those messages form a conversation that can be fed directly into Claude.

Step 4 shows that a prompt does not need to carry all the data for its task. It opens the conversation, and Claude can use tools to fetch what else the task needs.